**Showing progress while Claude Sonnet 5.6 reasons**

An interface that used streamed summaries of Claude's reasoning as its progress display loses that signal after a move to Claude Sonnet 5.6, because no summary appears until the reasoning it covers is finished. The same wait is a timeout concern for LiteLLM users and for clients that wait on text, and their code has to prevent those timeouts. For the display, developers can build a different progress indicator, or swap thinking summaries for the beta feature called thinking titles.